The probe-sdk skill reference in the partner-built Zoom plugin for Claude carries a versioning warning for Zoom's Probe SDK: "Keep optional URLs/versioning aligned with package version to avoid JS/WASM mismatch." The optional URL keys that the reference lists are `PROBE_JS_URL`, which overrides the location of the probe runtime JS, and `PROBE_WASM_URL`, which overrides the location of the probe runtime WASM loader.